If revenue changes in a presentation, a "+15% YoY" label elsewhere may go stale, and so may a share percentage. Someone has to decide whether to recompute those dependent figures or leave them. The deck-refresh skill in the anthropics/financial-services repository gives that choice to the user: Claude is instructed to raise the question at the start, while collecting the new numbers, and to do no recalculation of growth rates or shares without being asked to.